A component can exist both in a Figma file and as an implementation in a codebase, and the two can be mapped to each other. The example prompt "Connect my Button component to its Figma counterpart", from the marketplace listing of the Figma plugin for Claude Code, asks for such a link. The plugin's command for establishing these mappings is shown here:

```
/code-connect-components
```